**I'm new to this. I typed /ship in the Claude Desktop app's Code tab and a card came up with Allow and Deny. What happens with each?**

In the Desktop app's Code tab and in the Claude Code VS Code extension, `/ship` can show that card and wait for your answer before it commits and pushes. Choosing **Allow** lets `/ship` commit, push, and open the pull request, after which Claude reviews your change. Choosing **Deny** ends `/ship` with no review at all. If a watch (Claude's ongoing work on a pull request) is already running, **Deny** doesn't stop it.

The card doesn't appear every time. In some cases, such as a public repository or sandboxing turned on, `/ship` skips both the card and its own commit and push.